A campaign coordinator spends the end of every project retyping approved ad text into an advertising account. He asks what an automated hand-off could look like and whether a person still checks it.

Anthropic's January 2026 article describes the last step of the workflow built by its growth marketer Austin Lau. It starts with `/rsa`, a custom slash command he created in Claude Code for Google's responsive search ads. Once the copy feels right to Lau, Claude Code combines everything into a CSV file. The export holds the relevant campaign and ad group columns, along with 15 headlines and 4 descriptions per ad. The 15 headlines match the number that, according to the article, responsive search ads demand. The file is ready to upload directly into Google Ads, but only after undergoing manual review.